**What Claude collects before placing a new initiative**

To suggest where a new piece of work belongs on a roadmap, Claude is directed to weigh current priorities and capacity. It also collects the item's name and description, its priority and estimated effort, the target timeframe, the owner, and any dependencies. These instructions make up the add-item operation of roadmap-update, a skill in the Product Management plugin from Anthropic's anthropics/knowledge-work-plugins repository.